**What permissions does Claude's recurring work have?**

When Claude does scheduled work in Slack, it gets the same permissions that a typed request would get, and it draws on the connections of the channel the work belongs to. That makes the choice of channel important: send the setup message in the channel where you want the job to run. Claude Tag calls these scheduled jobs routines.